**Q: Experienced coder here, checking something. When a note has CBC or CMP results, does Anthropic's procedure-coding skill use the panel code instead of the components? And what about imaging?**

It does. The procedure-coding skill in anthropics/healthcare says panels such as CBC, BMP and CMP bill as the panel code, not the components. Its laboratory and pathology category covers each ordered test that has a result in the note.

Imaging is abstracted study by study, by modality and body part, with the view/contrast detail that is documented. A further category, medicine services, takes in vaccinations administered, infusions, therapeutic injections, ECGs, pulmonary function and physical therapy.